**Q: Am I right that the claude-quickstarts Browser Use Demo has end-to-end tests that even try a very long conversation, not only unit tests?**

That is correct. Anthropic's Browser Use Demo keeps its end-to-end tests in `test_integration.py`, and the test README lists performance with large datasets of 1000+ messages among the things they cover. The rest of the file's coverage is:

- the complete message rendering pipeline
- state initialization and persistence
- event loop management with async operations
- error propagation across components
- the full user interaction workflow
- deeply nested content structures

By the README's count, the file has about 50 test cases. The command `pytest -m integration` runs only the integration tests.